**Q: I've got a long set of inbound domains that aren't in Common Room yet. Does Claude have to run a separate Prospector query for each one, and if not, how does it tell which result belongs to which row?**

Separate queries aren't needed. In List Mode, where the Common Room prospect skill qualifies a list the seller brings, Claude can put up to 25 domains into one `ProspectorCompany` query, written as an `or` group of `eq` clauses on `groupWebsite`. `ProspectorCompany` covers companies not yet in Common Room. Since one query returns several companies, Claude requests `primaryWebsite` and uses that field to match each result back to its row in your list.